**`loop.add_signal_handler` in a Python sandbox entrypoint**

`loop.add_signal_handler(signum, task.cancel)` connects an operating-system signal to cancellation of the asyncio task that runs `EnvironmentWorker.handle_item()`. A per-session container for self-hosted Claude Managed Agents (beta) registers it for both `signal.SIGINT` and `signal.SIGTERM`, because the Python SDK worker sets up no signal handlers of its own. Cancellation lets a stopped container upload the memory files that the agent changed. Awaiting the task under `contextlib.suppress(asyncio.CancelledError)` absorbs the resulting exception.

```python
task = asyncio.create_task(EnvironmentWorker(client, workdir="/workspace").handle_item())
loop = asyncio.get_running_loop()
for signum in (signal.SIGINT, signal.SIGTERM):
    loop.add_signal_handler(signum, task.cancel)
with contextlib.suppress(asyncio.CancelledError):
    await task
```